**A pen tester says an emailed sign-in link could make our Claude connector attach to the wrong account. Real issue? What's the fix?**

It's real: someone can trick a browser into logging in to the wrong account, and an emailed sign-in link is one way. On your permission screen, where the person allows a client such as Claude to access their account, the displayed email address helps them spot it. Back that up on the server. Include the displayed account's ID in the form, and on submission continue only if it equals the account logged in to that browser's session. On a mismatch, show your login page, or show the permission screen again for the logged-in account. Signing in with Claude is in beta, so behavior can change.